The team behind a code-review dashboard wants everything to scroll live: the agent's commentary, the tool calls it assembles, the tool output, and the remarks of a helper agent. Only the main agent's prose is appearing piece by piece.

That matches the scope of event deltas in Claude Managed Agents (beta). Event deltas are previews sent while the model is generating, and they cover assistant text on the single thread that the connection is reading. Tool use, tool results and MCP results never get a preview, so the dashboard can't animate them from deltas.

The helper's prose is reachable, though. The session-level stream previews the primary thread only, and each subagent's previews appear on its own thread stream. Open a second connection with its own accumulator:

```
GET /v1/sessions/{session_id}/threads/{thread_id}/stream?event_deltas%5B%5D=agent.message
```

The `%5B%5D` is the percent-encoded form of `[]`.